Audience, community health, content performance, individual user profiles, product ideas and user trends are the six topics named by a group of analytics tools available to Claude. In the same order, the identifiers are `analytics_audience`, `analytics_community_health`, `analytics_content_performance`, `analytics_individual_user_profile`, `analytics_product_ideas` and `analytics_user_trends`. All six come from the Claude marketplace plugin titled Gainsight (Customer Communities).